Picture a developer changing the effort setting round after round while hill-climbing a Claude-powered agent that delegates work to subagents. If the new value never arrives at those subagents, the rounds test nothing, and the failure is silent. The same risk applies to the model and the prompt. Guarding against it means verifying, ahead of the loop, that each tuned parameter propagates to all subagents and that their turns show up in the traces: a subagent propagation check.